The suffixes `Error` and `Exception` split the Claude API SDK classes (latest versions) for `enforced_spend_limit_reached`, the monthly spend cap's error code, into two groups of three languages.

- Python: `anthropic.EnforcedSpendLimitReachedError`
- TypeScript: `Anthropic.EnforcedSpendLimitReachedError`
- Ruby: `Anthropic::EnforcedSpendLimitReachedError`
- Java: `com.anthropic.models.EnforcedSpendLimitReachedException`
- PHP: `Anthropic\EnforcedSpendLimitReachedException`
- C#: `Anthropic.Models.AnthropicEnforcedSpendLimitReachedException`

The first three classes end in `Error` and the last three end in `Exception`. The C# class name also begins with `Anthropic`.